**Q: Tempted to hardcode `result: 'allow'` so my Claude Managed Agents sessions stop pausing on tool calls. Who's supposed to be making that decision in a PHP integration?**

Your code is, and hardcoding `allow` for every paused call is the thing not to do. When a tool-use event has `evaluatedPermission === 'ask'`, the session waits for your decision. The PHP pattern puts that decision in a function you write, here called `approve()`, which isn't part of the SDK:

```php
ManagedAgentsUserToolConfirmationEventParams::with(
    result: approve($event) ? 'allow' : 'deny',
    toolUseID: $event->id,
)
```

Inside it, either ask a person or apply a rule of your own. If nobody is attending the run, have it return false so the answer is `deny`. The class lives in `Anthropic\Beta\Sessions\Events`, and this `::with()` form needs PHP SDK 1.0.0 or later.